A fund accountant wants help with fee calculations but needs figures that come out the same on every run and that someone else can check. She asks whether Claude would be working out the numbers itself. Anthropic's guide "The AI investment firm" describes a different arrangement: exact calculations run as code. Limit checks, fee calculations and reconciliations run as deterministic code, meaning code that gives the same result for the same input, and that code can be tested and audited. Claude's part, as the guide sets it out, has three pieces. It writes the code, it writes the tests, and it explains what the code flags. In the accountant's case the fee figure comes from tested code, and when that code flags an item, Claude supplies the explanation.